Reporters in a local newsroom fire one query after another at the city's annual budget PDF. The developer wants those repeat lookups to perform better and has tried tucking a cache setting inside the file's `source` object.

Prompt caching in the Claude API fits the goal, since caching a PDF improves performance on repeated queries. The marker belongs one level up, though: `cache_control` sits on the `document` content block itself, beside `"type"` and `"source"`. The reporter's question follows in a text block. In this Python example, `pdf_data` is the base64-encoded budget:

```python
client = anthropic.Anthropic()
message = client.messages.create(
    model="claude-opus-5-6",
    max_tokens=1024,
    messages=[{
        "role": "user",
        "content": [
            {
                "type": "document",
                "source": {
                    "type": "base64",
                    "media_type": "application/pdf",
                    "data": pdf_data,
                },
                "cache_control": {"type": "ephemeral"},
            },
            {"type": "text", "text": "How much is allocated to road repair?"},
        ],
    }],
)
```